Three chapters of a grant application arrived from three co-authors as separate PDF files, and Kwame must send the funder one document with the chapters in order.

Anthropic's research-agent demo, in the anthropics/claude-agent-sdk-demos repository, has a `pdf` skill that does this with pypdf. A single `PdfWriter()` collects pages. Each input is opened with `PdfReader`, and `writer.add_page(page)` copies every one of its pages into the writer. Because there is only one writer, all pages end up in one file, following the order of the list. The result is saved with `writer.write(output)` to a file opened in `"wb"` mode.

```python
from pypdf import PdfWriter, PdfReader

writer = PdfWriter()
for pdf_file in ["doc1.pdf", "doc2.pdf", "doc3.pdf"]:
    reader = PdfReader(pdf_file)
    for page in reader.pages:
        writer.add_page(page)

with open("merged.pdf", "wb") as output:
    writer.write(output)
```